Rafael volunteers on a wiki project and has a local copy of a library that someone else maintains. He fears an automated audit might open an issue or post a patch in his name before he has read anything. The Default Attack Surface Reduction stage of the attack-surface-analysis skill, in the Claude Security plugin for Claude Code, forbids that. When Claude is about to contact upstream, file a report or publish anything externally, the instruction is "STOP, the user does this." The stage's completion checklist backs the rule with two items: no network access occurred, and nothing was published, reported or sent to anyone on the user's behalf. The gate patches, which restrict reachable but unused code, are left under the stage's `gates/` folder. Rafael decides whether to send any of them to the maintainer.